**I'm demoing an agent session on a shared screen and want each streamed event to appear the moment it happens. Everyone says `jsonl` for streams, so is that the setting in `ant`?**

That advice is aimed at scripts that parse the output. For a person watching a live `stream` command in the Anthropic CLI (`ant`), the setting is `--format yaml`, with `-r` (`--raw-output`) left off the command. That combination shows the events as they arrive.

Do pass the format explicitly. Before `ant` 2.17.0, a `stream` run at a terminal with no `--format` opened the interactive `explore` TUI. Keep `--format jsonl` for anything automated, because the `yaml` form of lists and streams changes in 2.17.0 to a single YAML list.